**No SDK on our side, only raw HTTP. Is there an endpoint that explains why a user's MCP OAuth token stopped renewing?**

Yes. Claude Managed Agents (beta, header `managed-agents-2026-04-01`) has a diagnostic operation for this, called `mcp_oauth_validate`. It works on an `mcp_oauth` credential, which is an OAuth token for an MCP server stored in a vault, the collection of credentials tied to one end user. The REST call is:

```
POST /v1/vaults/{vault_id}/credentials/{credential_id}/mcp_oauth_validate
```

Fill in the ID of the vault and the ID of the credential whose refresh failed. Run it before you react, because the correct handling depends on the type of error. A revoked grant needs the user to authorize again, while a temporary server or network problem calls for waiting and retrying.